Export-and-archive is the approach in which a Compliance API integration copies data to its own storage. It is called for when data has to outlive retention or deletion: audit or legal-hold horizons beyond 6 years, a content-retention policy shorter than the eDiscovery horizon, a finite custom period that would expire needed local session transcripts, chat or remote session content required after deletion, Claude Tag transcripts that must be kept, and workflows that might hard-delete. In every other case, rely on direct API retrieval and avoid maintaining a parallel copy.